Every Monday, Bernard checks by hand whether a newer version of the Claude Code plugin is out for IntelliJ IDEA. On a second machine, where he has deliberately left the command-line tool uninstalled for now, he keeps dismissing a notice that it can't be found.

Two general settings of the Claude Code plugin for JetBrains IDEs, under **Settings → Tools → Claude Code [Beta]**, end both chores. **Enable automatic updates** checks for plugin updates and installs them; they are applied on restart, so a new version takes effect only then. **Suppress notification for when Claude Command is not found** skips the notifications about the missing Claude command. Suppressing the notice only silences it: the plugin bundles no CLI, so Bernard must install the Claude Code CLI before using the plugin on that machine.